To see the steps recorded by the Anthropic SDK and the steps recorded by the Claude API in a single record of a request, a developer sets up OpenTelemetry SDK tracing and API tracing together. Each of the two can also run alone. Running the pair yields the full set of data, including client tools run by the tool runner, which only SDK tracing sees, and server tools, which only API tracing sees.